`max_tokens`, the output limit on a Claude Messages API request, needs headroom when adaptive thinking runs at `high` effort or higher (`high`, `xhigh`, `max`). Adaptive thinking is the mode in which Claude decides per request how long to reason, and effort sets how readily and deeply it does so. At those upper levels Claude is more likely to use the whole `max_tokens` allowance, so choose a value that leaves room.